`@claude review` is the comment command that runs Claude Code's Code Review again after a review didn't finish. Use it when the **Claude Code Review** check run on a GitHub pull request is titled **Code review failed** or **Code review timed out**. Post it as a top-level comment on the pull request:

```
@claude review
```

The commenter needs write, maintain, or admin permission on the repository. One exception applies: if the check run's summary says that a new review of the commit has been queued automatically, wait for that review instead of commenting.